**An agent changed a memory in my Bedrock store and I'd love to find the exact step that did it. Does the version point back to the run?**

It does. When an agent writes through a memory tool in a Managed Agents memory store on Amazon Bedrock (beta), the version's `created_by` is a `session_actor` with three IDs. `session_id` (`sesn_...`) identifies the session. `session_thread_id` (`sthr_...`) identifies the thread whose agent made the call. `tool_use_id` (`sevt_...`) is the `id` of that call's `agent.tool_use` event, which is the step you are looking for.

```json
"created_by": {
  "session_id": "sesn_011CZkZAtmR3yMPDzynEDxu7",
  "session_thread_id": "sthr_011CZkZVWa6oJjw1rgXZpnBt",
  "tool_use_id": "sevt_011CZkZHLu7fYzm1hXNPeRjv",
  "type": "session_actor"
}
```